A financial modeler wants Claude for M365 to rewrite several hundred linked formulas in a forecasting workbook, but Excel stalls after each edit. Excel recalculates dependent formulas after every change, so the fix is to pause calculation until Claude finishes:

1. On the Formulas tab, select Calculation Options, Manual.
2. Ask Claude for the changes. It writes the formulas without a recalculation after each one.
3. Press F9 once Claude is done. In Manual mode, results stay out of date until F9 is pressed.
4. Ask Claude to verify the formulas now that they have recalculated.
5. Select Calculation Options, Automatic again.

In Excel on the desktop, Manual applies to every open workbook; in Excel on the web, only to the current one. Saving in Manual mode can recalculate the workbook.